**Matching a credential to the platform for a skill lookup**

The credential a developer sends to retrieve a skill depends on where Claude is accessed. An `api-key` header belongs to Microsoft Foundry, and SigV4 signing belongs to Claude Platform on AWS. Two platforms take a Bearer value in `Authorization`: a gcloud application-default access token for Google Cloud (Anthropic managed), and an API key for the Claude API at `api.anthropic.com`. All four URLs end in `/v1/skills/$SKILL_ID`, where the variable holds the skill's ID, and all four call the same operation, Get Skill.